**Worked example: triaging automated lead scoring**

A sales team asks whether it can score leads with AI. The use-case-triage skill, part of the ai-governance-legal plugin in Anthropic's claude-for-legal repository, exists to replace this kind of hallway exchange ("can we just use AI for this?") with a fast, calibrated answer drawn from the company's use case registry. Counsel runs the command with a description:

```
/ai-governance-legal:use-case-triage "Sales team wants to score leads with AI automatically"
```

Passing `batch` in place of a description triages a list. The skill also targets plain requests such as "can we use AI for X" or "is this approved".

**Clarifying.** Step 1 is to understand the proposal. If the description is vague, the skill gives Claude five questions:

- What is the AI doing: generating content, making a decision, surfacing recommendations or automating a task?
- Who or what does it act on: employees, customers, third parties or internal data only?
- Does a human review the output before anything happens, or is it automated?
- Which vendor or tool is proposed?
- Is it internal-only, or does it touch customers or other external parties?

The lead-scoring request names no vendor, for instance, so the fourth question is still unanswered.

**Classifying.** Once the proposal is specific enough, the workflow moves through a registry lookup, a check against the company's red lines and the classification itself.

**Reporting.** The output contains the classification, the reasoning, the governance tier and any cross-plugin handoffs. A conditions table is included if the result is conditional, in line with the skill's aim of making conditions concrete and the next step obvious. If lead scoring was not already in the registry, the skill ends by proposing a registry update.